A bookkeeper who codes on weekends has Anthropic's browser-driving demo running, and her first idea is to sign in to the company's bank portal so that Claude can download statements.

That plan goes against the demo's own warning. She is running the reference implementation of Claude's computer use, the feature in which Claude sends tool requests for clicks, typing and screenshots that the developer's environment executes. This implementation, the Claude Computer Use Demo from the Anthropic quickstarts repository on GitHub, is intended for experimenting with computer use in a safe, contained environment. It runs in a Docker container with Firefox. Its chat panel warns never to give access to sensitive accounts or data.

She should leave the bank login out and try Claude on pages that involve no sensitive account or data.